**A missing Secret Manager version stops the Agent Proxy from starting**

Leaving the version off a Google Cloud Secret Manager path keeps Claude Code's self-hosted Agent Proxy from starting. End the path with either a version number or an alias, `latest` being one example. To fetch the value, the proxy connects to `secretmanager.googleapis.com` on outbound port 443, and Private Google Access supports that connection. The complete form, written in the `material` field of an entry in the proxy's secrets file, is `gcp-secretmanager:projects/<project>/secrets/<secret>/versions/<version>`.